**When meeting controllers become safe to use in a Zoom Windows app**

Successful authentication is not enough for a Windows app to call `GetMeetingAudioController` or the other controllers of Zoom's Meeting SDK. Three more things have to happen first, as laid out by the Zoom plugin in Anthropic's `knowledge-work-plugins` repository. The app creates the meeting service through `CreateMeetingService`, it either joins or starts a meeting, and it holds off until the SDK signals that it is in the meeting. That signal is the `MEETING_STATUS_INMEETING` callback.